Extra whitespace and page numbers are the two kinds of clutter that the Claude Cookbook guide "Summarization with Claude" addresses after pulling text out of a PDF in Python. Whitespace comes first, handled by a substitution that leaves one space where there were many. Page numbers are the target of a second pattern, and `text.strip()` trims the ends of what is returned.

```python
# Remove extra whitespace
text = re.sub(r"\s+", " ", text)
# Remove page numbers
text = re.sub(r"\n\s*\d+\s*\n", "\n", text)
return text.strip()
```

These lines form the body of the function named `clean_text`.